# Extending what Claude can reach: MCP servers, LSP servers and subagents in Claude Code plugins

A Claude Code plugin is assembled from components: skills, commands, agents, hooks, MCP servers, LSP servers and others. None of these types is mandatory, so an author includes only the ones the plugin needs. Three of them extend the tools and help available to Claude during a session.

An **MCP server** supplies Claude with tools from an external system. A plugin declares its servers in `.mcp.json` at the plugin root, under the `mcpServers` key:

```json
{
  "mcpServers": {
    "db": {
      "command": "node",
      "args": ["${CLAUDE_PLUGIN_ROOT}/server.js"]
    }
  }
}
```

This entry launches a local server from a script shipped inside the plugin. When the plugin is called `my-plugin`, `/mcp` lists the server as `plugin:my-plugin:db`.

An **LSP server** provides diagnostics and code navigation for one language. Its declaration lives in a different file, `.lsp.json`, also at the plugin root. The following connects the Go language server for `.go` files:

```json
{
  "gopls": {
    "command": "gopls",
    "args": ["serve"],
    "extensionToLanguage": {
      ".go": "go"
    }
  }
}
```

A **subagent** is a separate assistant that has its own instructions and its own context window, and Claude can hand it a task. Every Markdown file under `agents/` defines one subagent. The frontmatter carries fields such as `name`, `description` and `model: sonnet`, and the body of the file is the subagent's system prompt.

A plugin holding only `.lsp.json`, or only one agent file, is a legitimate plugin in Claude Code. Users on claude.ai or in Cowork get a different set of components loaded.